During a code review, a mentor at a coding bootcamp finds that a student's browser-only scheduling app, which connects to Zoom, has its credential written straight into the JavaScript:

```javascript
const CLIENT_SECRET = "abc123";
```

The student asks what the harm is. The PKCE guide in the Zoom plugin of Anthropic's knowledge-work-plugins repository marks this pattern as insecure. A client secret embedded in mobile or single-page app (SPA) code can be found by anyone who decompiles or inspects the app. The guide lists three steps an attacker can then take: extract `CLIENT_SECRET` from the app, intercept the authorization code that the OAuth server returns after the user authorizes, and exchange that code for tokens using the stolen secret. For such public clients the guide requires PKCE (Proof Key for Code Exchange), which works without a client secret.